**Can I see how many sessions used a plugin, split between Claude Code and Cowork?**

*Invocation totals don't tell me whether it's one marathon session or lots of them.*

Yes. Every row from the Claude API's beta `GET /v1/organizations/analytics/plugins` endpoint carries a `claude_code_metrics` object and a `cowork_metrics` object. Each contains `distinct_session_plugin_used_count`: in the first, it counts distinct Claude Code sessions in which the plugin was invoked; in the second, distinct Cowork sessions.

```json
"claude_code_metrics": {
  "distinct_session_plugin_used_count": 0
},
"cowork_metrics": {
  "distinct_session_plugin_used_count": 0
}
```

Handle null as well as numbers. On aggregated rows where a distinct count cannot be computed, the field is null, so a null there should not be read as zero sessions.